`closed`, `publicInternet` and `gateway` are the three values of `egress.mode` in `cma-values.yaml` for self-hosted Claude Managed Agents sandboxes on Kubernetes. All three allow your servers and the dispatcher. `closed`, the default, stops there and offers no DNS server. `publicInternet` adds a DNS server and the public internet. `gateway` adds the hosts you list, reached through the egress gateway. Since a prompt injection can make an agent send data to any address its sandbox can reach, use the narrowest mode in which the agents' commands work.